# Scenario: finding out what changed in a Claude Design project

A designer reports that a Claude Design project shows old files and that a teammate can no longer open it. An admin turns to the Compliance API endpoint `GET /v1/compliance/activities` and picks values for the `activity_types[]` filter.

For the old files, the type to check is `design_project_version_restored`. It is recorded when the working tree is rolled back to a previously saved version and that version's files replace the current ones. `design_project_updated` describes a metadata update, while `design_project_created` and `design_project_deleted` mark creation and deletion. Cowork falls outside this family: an update to a Cowork session is `cowork_session_updated`.

The lost access has two possible explanations in the feed. If the teammate relied on the project's link, `design_project_sharing_updated` shows a change to who the link works for or what link visitors may do. If the teammate had individual access, the relevant types are `design_project_member_removed` for revoked access, `design_project_member_role_updated` for a role change, and `design_project_member_added` for the grant.

```
GET /v1/compliance/activities?activity_types[]=design_project_version_restored&activity_types[]=design_project_sharing_updated&activity_types[]=design_project_member_removed
```

The designer also asks whether anyone began moving projects to claude.ai artifacts. `design_systems_migration_started` answers that: it records a member starting a migration run that publishes projects as artifacts, limited to the types in `project_types`. A related type, `design_project_statement_accepted`, applies to HIPAA organizations, where it records a member choosing the move after being shown a statement about it.